# Decision guide: moving the materiality threshold in the regulatory-legal plugin

The regulatory-legal plugin in Anthropic's claude-for-legal GitHub repository keeps a materiality threshold in each user's profile. This setting decides whether a regulatory change is treated as "notable", "report" or "digest only", and it filters what `/reg-feed-watcher`, the skill that sweeps regulator feeds, puts out. The threshold is edited through `/regulatory-legal:customize`. Four situations cover what that skill instructs Claude to do.

**The digest feels too long.** Tightening the threshold makes the `/reg-feed-watcher` digest shorter. Anything that falls under the new threshold leaves the weekly digest, yet those items can still be searched.

**The threshold would be so tight that little gets through.** A weekly digest combined with a threshold that yields fewer than one item a quarter is one of the skill's named examples of an internally inconsistent profile. Claude is to flag the tension. Another named example is a regulator in scope that covers no jurisdiction in the user's footprint.

**The user wants to see more items.** The threshold may be lowered. Claude is told to warn the user, however, when the change is heading toward the point at which the digest turns into noise.

**The user wants cleaner output by stripping markers.** This request is treated differently from a threshold adjustment. The skill calls three features load-bearing and says they must not be removed: the `[verify]` tags on cited regulations, the source attribution on feed pulls and the `[review]` flag on gap triage.